**After the doubled baseline finishes, what am I supposed to do with its output? I've got two runs of my current Claude API setup and no candidates yet.**

Put it to three uses. First, the gap between the two identical runs is your noise, in seconds and in quality, and it supplies the numbers for the decision rules of the measured latency search (the staged comparison of many speed changes on an eval). Second, the run feeds the prices for the plan, since the baseline can now be priced from its measured cost per request. Third, it feeds the eval check, a step that comes before every search. All three draw on that one candidate-free run.